# Troubleshooting organization access in Claude for Government

These entries are for tenant administrators. An organization is a workspace of users and seats within the agency's tenant.

**People are landing in the wrong organization, and the Organizations page has no setting for it.**
Placement is not controlled on the Organizations page. Review the routing rules on the **Identity and access** page, which determine the organization a user joins.

**The new Primary Owner says no email arrived.**
This is expected. Entering an address in **Primary Owner email (optional)** creates the account, but no invitation goes out. Tell the person where to sign in. The field is meant only for someone without an existing account in the tenant, at an address on one of the tenant's verified domains.

**A newly added organization has no seats.**
Seats are a separate step after creation. Assign them on the **Seats** page. If the organization's billing account (the credit and seat pool that funds it) has no pool of seats, the organization needs a seat tier of its own instead.

**People in a new organization still need to import from Claude for Government Web.**
Check that the import is enabled in the new organization.

**Users cannot sign in after their organization was deactivated.**
Deactivation also deactivates the users who were still in the organization, and they cannot sign in. Routing rules that target the organization stop matching as well. Reactivating the organization later does not necessarily reactivate those users.